**Q: I've underwritten plenty of properties, and I assume the occupancy forecast in the Radix Underwriting plugin for Claude projects expected leasing activity on top of the rent roll. Does it?**

A: It doesn't. The `occupancy-forecast` skill uses only committed changes. Starting from a Radix deal's latest rent roll, the record of a property's units and leases, it builds a forward occupancy view at 30, 60 and 90 days. The Claude marketplace listing describes committed changes such as signed future leases, which are scheduled move-ins, and notices to vacate, which are confirmed move-outs. A lease that is merely expected and has not been signed is not a committed change, so the 30/60/90-day view leaves it out.